# Three Perspectives on Grant Guardian

Grant Guardian is a tool from the Patrick J. McGovern Foundation (PJMF) that uses Claude to review nonprofit finances for grant makers. The Claude Enterprise case study on PJMF records how a user, the foundation's president and the foundation as a whole see it.

## A user's account

Sabra Williams is IT Manager at the United Way of Greater Philadelphia and Southern New Jersey. Compared with the previous manual process, she said, Grant Guardian "has made everything simpler, saving us significant time and money." Her organization had leaned on volunteers and consultants because the internal team couldn't manage the whole due diligence workload of its portfolio alone; with the tool, the team completed it quickly on its own. In her description, uploading a nonprofit's financial documents leads to an automatically generated report that even people without an extensive finance background can easily interpret.

## The president's view

Vilas Dhar, PJMF's President, argued that philanthropy has often faced complex and important decisions with technology unfit for the purpose. In his words, "Grant Guardian is an early example of how AI systems like Claude can support a different kind of practice that helps foundations engage more thoughtfully, understand more deeply, and better align their work with the needs of partners at the frontlines of social change."

## The foundation's expectations

Over the next several years, PJMF envisions two dimensions of change. One is operational: tools like Grant Guardian bringing greater transparency and strategic consistency. The other is helping grantees apply AI to their mission-driven work. PJMF trains other funders to assess grant proposals incorporating AI, and its Learning Hub offers nonprofits workshops and other materials.